"An intelligent financial ecosystem where people can access the tools and capabilities they need in one place" was the goal that founder and CEO Yoni Assia set against simply adding AI to a trading app. Reaching it in 2026 meant a new mobile app, a pro desktop platform for active traders, an App Store open to outside developers, and a worldwide brand rollout. Regulators in several markets had to be satisfied, and everything had to span trading, investing, wealth management, and neo-banking. This was etoro's 2026 roadmap, as told in Anthropic's case study.